**Q: I'm new to the Claude apps gateway. How do I make it send Claude requests to Google Cloud's Agent Platform, and what should I use to authenticate?**

Add an upstream, meaning a destination for inference, to the `upstreams` section of `gateway.yaml`. The provider name for Google Cloud's Agent Platform is `vertex`:

```yaml
upstreams:
  - provider: vertex
    region: us-east5
    project_id: example-prod
    auth: {}
```

The empty `auth` block is deliberate. It tells the gateway to use Application Default Credentials, which is the preferred method. The alternative is a service account key file, written as `auth: { service_account_json: /secrets/sa.json }`. Swap in your own region and project ID for the example values.